**I assume everything a Managed Agents session lists can be fetched, so my Go loop will just download each entry. Anything wrong with that plan?**

One thing: some entries cannot be fetched. A file whose `Downloadable` field is false fails with a 400 on download, so skip it. Also watch the namespaces in the Anthropic Go SDK. The session-scoped listing is on `client.Beta.Files`, while the download is on `client.Files`. With `files` as the iterator from `client.Beta.Files.ListAutoPaging`:

```go
for files.Next() {
    f := files.Current()
    if !f.Downloadable {
        continue
    }
    resp, err := client.Files.Download(ctx, f.ID, anthropic.FileDownloadParams{})
    if err != nil {
        panic(err)
    }
    data, err := io.ReadAll(resp.Body)
    resp.Body.Close()
    if err != nil {
        panic(err)
    }
    fmt.Println(f.ID, len(data))
}
```

The bytes come from `resp.Body`, which you read with `io.ReadAll` and then close.